A reader of a trade study needs to know whether a score came from analysis or from an engineer's judgment. In the case where no design option has any analysis results, the comparison can still be produced, resting on judgment alone, with that basis stated throughout the output. Each score is labeled as judgment-based and is never passed off as analysis-based. This instruction to Claude comes from `trade-study-report`, the trade study skill in Anthropic's Claude for Manufacturing plugin.